An exploratory round in eval hill-climbing tries a different lever of a Claude-powered app in order to learn where the headroom lies. A lever is a part of the app that can be changed, such as a tool description or an API parameter. The analyzer subagent that proposes changes is free to suggest such a switch in place of another wording of the same sentence. This is acceptable in general and especially in the early rounds of the loop.